**One connector entry for a mixed fleet**

Ravi looks after Windows, Mac and Linux machines at a game studio. His search auth script lives at a different path on each, so he keeps three configurations for Claude Desktop on 3P (third-party).

The `platformOverrides` object of a `managedMcpServers` entry folds them into one. Its children are `win32` (Windows), `darwin` (macOS) and `linux`. On that operating system, each setting given replaces the entry's own, and a setting left out keeps the entry's value. Lists and maps are replaced, not merged.

```json
{
  "name": "web-search",
  "server": "websearch",
  "provider": "brave",
  "headersHelper": "C:\\studio\\auth.cmd",
  "platformOverrides": {
    "darwin": { "headersHelper": "/Library/studio/auth.sh" },
    "linux": { "headersHelper": "/opt/studio/auth.sh" }
  }
}
```

Ravi proofreads every block, because a mistake under any operating system drops the server on all of them. Older versions ignore `platformOverrides` and use the entry's values.